A backend engineer at an auto insurer has a Python service that asks Claude for claim memos. Corrupted records sometimes get through, and he currently waits for the whole reply before scanning it for signs of trouble. He wants the call to quit early on bad input.

With Anthropic's Python SDK, he adds a sentinel stop sequence: a marker that the system prompt tells Claude to emit, registered in `stop_sequences` so that generation halts when it appears. Here `MODEL` is his model string, `MEMO_SYSTEM` his existing system prompt and `claim_text` the incoming record.

```python
import anthropic

client = anthropic.Anthropic()
r = client.messages.create(
    model=MODEL,
    max_tokens=4096,
    stop_sequences=["<CANNOT_REVIEW>"],
    system=MEMO_SYSTEM
    + "\n\nIf the claim record is malformed or unparseable, emit the literal "
    "token <CANNOT_REVIEW> immediately and stop.",
    messages=[{"role": "user", "content": claim_text}],
)
```

The instruction and the parameter name the same string, and `max_tokens` stays generous for valid memos.